Picture two Claude Platform workspaces with one bucket between them: the first has been sending data there already, and you have just selected the bucket for the second. Seeing fresh objects under `slab/` or `safeguards-data/slab/` won't confirm that the second workspace's selection is active. Keep real traffic back and check with your Anthropic account team. This exception applies to the bucket picked under **Sealed Safety Data storage** in Enterprise Frontier Safeguards, which is in beta.